**What connector access a brand-new custom role starts with**

Members of a freshly created Claude Enterprise custom role can use the tools on each connector but have to confirm every call, unless the admin changed that. An admin who wants members to be able to set their own approval to "Always allow" raises the connector to "Always allow," and one who wants it hidden from the role lowers it to "Blocked." The Connectors tab appears during role creation so the starting value is visible before saving. That starting value is "Needs approval."